**My habit is to answer every tool call, even with an error string. For a denied custom tool call in Claude Managed Agents, should I send a result saying "not permitted"?**

Drop that habit for denied calls. In Claude Managed Agents, a custom tool is one that your application executes after an `agent.custom_tool_use` event, and a denied call gets nothing from the tool side: you don't run the tool, and you don't send a `user.custom_tool_result` for it. A result belongs only to a call whose `evaluated_permission` was `allow`, or to an `ask` call that you approved with a `user.tool_confirmation`. If the call was `ask` and you turned it down, the confirmation is your answer and no result follows.